**Could I skip Anthropic's wait tool and define my own custom tool named `wait` with the same input?**

The name alone doesn't make it the wait tool. For async tools on the Claude API, only an entry of this form counts:

```json
{ "type": "wait_20261101", "name": "wait", "max_wait_seconds": 600 }
```

A custom tool that happens to be called `wait` won't meet the rule that any request whose `messages` contain a running result or a late result (the first "still running" answer to a slow call, or output sent afterward) must declare the wait tool. You also can't list both in `tools` side by side. If you want to keep your custom tool, give it a different name and declare the wait tool next to it.